On Claude Team and Enterprise plans, one organization-wide configuration, set by the admin, decides which hosts Cowork shell commands can reach. Anyone who knows the individual-plan labels needs to translate them: what individual plans call **Use the internet while making files** appears as **Allow network egress**, **Which sites to allow** becomes **Domain allowlist**, and **Add a website** becomes **Additional allowed domains**. The admin finds all three under **Organization settings > Capabilities**.